**Q: I've always heard that cosine is the only sensible metric for text embeddings. Why does the Claude Cookbook's LangChain RAG agent example create its Pinecone index with dotproduct? Is that a mistake?**

It isn't a mistake. The requirement is that the index's metric be compatible with the embedding model, and for Voyage AI's `voyage-2` embeddings either cosine or dotproduct qualifies. The tutorial "Claude RAG agents with LangChain v1", published March 14, 2024, named both as options and chose dotproduct. In Python with `pinecone-client` 3.1.0:

```python
from pinecone import Pinecone, ServerlessSpec

pc = Pinecone(api_key="<YOUR_PINECONE_API_KEY>")
pc.create_index(
    "claude-3-rag",
    dimension=1024,
    metric="dotproduct",
    spec=ServerlessSpec(cloud="aws", region="us-west-2"),
)
```

The metric is supplied at index creation, next to the dimension, which is 1024 for `voyage-2`. That two-option guidance was given for this Voyage AI model specifically.